**Foundry direct sign-in in Claude for Microsoft 365**

Foundry direct connects the Claude Office add-in to a Microsoft Foundry resource, and what the user does at sign-in depends on the admin's setup. If the admin pre-filled the Azure resource name and API key, the add-in connects automatically. If the admin enabled keyless sign-in, the add-in uses the user's Microsoft work account and no key is involved. In any other case, the user enters the values that the IT team provided and selects Connect.